`/legal-clinic:draft` is the command that runs the draft skill of the legal-clinic plugin in Anthropic's claude-for-legal repository. It takes one argument, the type of document the clinic student wants drafted. Two invocations shown in the skill file are:

```
/legal-clinic:draft eviction-answer
```

```
/legal-clinic:draft asylum-declaration
```

The skill's argument hint also lists 'demand-letter' as an example of a document type.